**Decision guide: which component of Google Search Console by Markifact fits the task?**

Markifact makes a Claude marketplace plugin called Google Search Console by Markifact, which appears under Marketing, APIs and Websites and is meant for following rankings, clicks and indexing from within Claude. Alongside its Markifact connector, which connects to api.markifact.com, the plugin ships two components with different jobs: getting-started and google-search-console.

**Choose getting-started when the question is about the plugin itself.** This component is intended for onboarding or for guidance on the plugin's workflow. It teaches a user how to use the Markifact plugin to:

- discover and run marketing operations;
- select connections and accounts;
- work with files.

**Choose google-search-console when the question is about a site in search.** This component works with Google Search Console through Markifact. Its listed uses are:

- search performance reports, which cover queries, pages, clicks, impressions, CTR (click-through rate) and position;
- AI search results;
- URL indexing checks;
- sitemap management.

**Matching common needs**

| The user wants to | Component |
|---|---|
| Learn how to select a connection or an account | getting-started |
| Find out how to discover and run a marketing operation | getting-started |
| Get guidance on working with files | getting-started |
| See impressions and CTR for queries or pages | google-search-console |
| Look at AI search results | google-search-console |
| Check the indexing of a URL | google-search-console |
| Manage a sitemap | google-search-console |